A subtitle-cleanup service is moving from the Claude API to Google Cloud, and its developer has begun writing a function that translates model names for the new host. The service runs on Claude Opus 4.8.

For that model the function has nothing to convert. Claude is offered there in two forms, Claude Models on Google Cloud (Anthropic managed) and Claude Models on Google Cloud (Google managed). With the Claude 4.6 generation and later, both use the same ID format as the Claude API:

```text
claude-{name}-{major}[-{minor}]
```

So the name keeps the shape `claude-opus-4-8`, with no date and without the `anthropic.` prefix seen on Amazon Bedrock.

The match has a limit. Models from before the 4.6 generation have dated IDs, and the Google managed offering writes those with `@` before the date, as in `claude-haiku-4-5@20251001`.